**I thought the `[examples]` extra of `commerce-common` was the one that pins the test tools. Is that so? And what are the other extras?**

No, the test tools are pinned in `requirements-dev.txt`. In Anthropic's anthropics/commerce-agents repository, the `[examples]` extra of the `commerce-common` package adds what the example hosts import. There are two other extras, each tied to one module with optional dependencies. `[sdk]` installs those of `agent_sdk.py`, the SDK runtimes' shared plumbing, which needs `claude-agent-sdk`. `[mcp]` installs those of `mcp_server.py`, the MCP servers' shared plumbing, which needs `mcp`.